**How to fill the quoting tabs of the claude-for-manufacturing consolidated dataset**

The `quote-build` skill in the claude-for-manufacturing plugin works out machine hours from two tabs before it opens any model. With a current-revision routing or a trustworthy set of actuals in place, the design step only cross-checks the quote. These steps follow the dataset's contract.

1. **Check that a routing source exists.** If there is none, omit the `routings` tab and have the report name it as missing. Do not write an empty tab, which would falsely say "this part has no operations."
2. **Set the grain.** `routings` takes one row per part, revision and operation and joins on part. `operation_actuals` takes one row per production work order and operation and joins on production work order and part.
3. **Record the work center as a pair.** Both `work_center` and `work_center_verbatim` are required. Fill `cell` from the machine class to work center map in the Plant context; with no map, leave it null and say so in the report.
4. **Copy times as stated.** `setup_hours` and `run_time_per_unit` are never converted.
5. **Read the unit.** Set `run_time_unit` to `min`, `h` or `undeclared` from the header or a unit column. The size of the number is not evidence of the unit.
6. **Flag unit trouble.** Set `time_unit_flag` when a unit is undeclared or when the two tabs use different units for the same part and operation. The flag names both units and computes no conversion.
7. **Leave an unknown split null.** Where setup and run arrive as one figure, `actual_setup_hours` and `actual_run_hours` are null and `confidence_reason` says the split is unknown.